Looking through the Claude Console for a place to enter a Google Cloud KMS key gets the Owner of a landscape-design studio nowhere, because the studio is on Claude Enterprise.

Claude Enterprise takes its customer-managed encryption key (CMEK) in claude.ai. An Owner or Primary Owner opens **Organization settings**, goes to the Data and privacy page (`claude.ai/admin-settings/data-privacy-controls`), and finds **Encryption keys**. After clicking **Add key**, he enters a **Display name**, selects **Google Cloud KMS**, ticks the checkbox confirming he has read the CMEK documentation, and clicks **Continue** to supply the key's full resource name.

Two consequences deserve attention first. The key can't be removed or replaced once added. Adding it also turns off or changes some features for every user in the organization. If the studio only wants to experiment with CMEK, it should do so in a separate organization.